Token counts on a TypeScript Agent SDK result can leave out part of the work, depending on which field they come from. One field on `SDKResultMessage` counts the main agent loop and nothing else, so subagent calls and auxiliary model calls are missing from it. In streaming-input sessions it also describes a single turn. That field is `usage`, and these limits are why `modelUsage` is the preferred field for token and cost accounting.